To have Claude build and test a project with sandboxed commands in the Python Agent SDK, write the settings as a plain dict: sandbox on, Bash auto-approved, a stop if the sandbox can't start, and local binding allowed (on macOS, this lets processes such as dev servers listen on ports and connect to localhost). That dict becomes the `sandbox` argument of `ClaudeAgentOptions`. Call `query()` within `try` so a startup failure is caught.

```python
from claude_agent_sdk import query, ClaudeAgentOptions

options = ClaudeAgentOptions(
    sandbox={
        "enabled": True,
        "autoAllowBashIfSandboxed": True,
        "failIfUnavailable": True,
        "network": {"allowLocalBinding": True},
    }
)


async def main():
    try:
        async for message in query(prompt="Build and test my project", options=options):
            print(message)
    except Exception as error:
        print(f"Session ended with an error: {error}")
```